Authenticating with the API, sending basic requests, managing a conversation, writing system prompts and generating structured output are the fundamentals taught in Claude Academy's "Claude on Google Cloud" course. A developer new to using Claude models on Google Cloud should begin with these. All five are gathered in the course's starting section, "Accessing Claude with the API".